Claude Models on Google Cloud, Claude Platform on AWS, Claude in Microsoft Foundry and the Amazon Bedrock offerings follow a single authentication rule. Code running against any of them presents the credentials of that cloud platform. On Amazon Bedrock the rule holds for both Claude in Amazon Bedrock (`bedrock-mantle`) and Claude on Amazon Bedrock (`bedrock-runtime`). CLI sign-in, Workload Identity Federation, App Attest and Developer API keys are the methods for Claude Console accounts and organizations.